Self-managed sandboxed execution puts the code that Claude writes into a locked-down container on the developer's own infrastructure. Blocking network egress is one example of the security restrictions such a container applies. It is one way to build programmatic tool calling, the pattern of Claude invoking tools from code, without the managed version on the Claude API. The approach is meant for cases that meet two conditions together: security is critical, and Anthropic's managed solution does not satisfy the requirements.